An agent that knows how many tokens remain can decide what to do first and bring its work to a graceful finish. Claude Opus 4.7 got that visibility on April 16, 2026, in the form of a countdown that runs across thinking, tool calls, tool results, and output for an entire agentic loop. The allowance is advisory. The feature, released in beta behind the `task-budgets-2026-03-13` header, is called task budgets.